The confirmation read is the check of Claude API usage and cost reports that verifies savings once a cost change has been cut over to production. It is valid only where the traffic is attributable, and a shared key is the caveat to watch. The before and after periods must be read from the same API with the same bucket width, and both ends of each period must fall on bucket boundaries. Set `ending_at` at or before a `data_refreshed_at` value that has already been seen.